**Q: Our workspace has Enterprise Frontier Safeguards, which I thought was enough for Claude Managed Agents sessions without human review. They still don't run. What else blocks them?**

Enterprise Frontier Safeguards (EFS) is necessary but not sufficient. With Anthropic Human Review off, as it always is under EFS, any one of these stops Claude Managed Agents from running sessions:

- You reach Claude Platform through a cloud provider instead of directly.
- The workspace isn't using EFS for your own organization, for example because you use it to offer EFS to your customers.
- The workspace has a user profile attached.

Since you already have EFS, check the access route, whom the EFS setup serves, and whether a user profile is attached. A workspace with Anthropic Human Review on isn't subject to these limits.